**The application data directory in Claude for Government**

The application data directory is the local folder in which Claude Desktop on Claude for Government keeps conversation content. Its path depends on the operating system:

- Windows: `%LOCALAPPDATA%\Claude-3p`
- macOS: `~/Library/Application Support/Claude-3p`
- Linux: `~/.config/Claude-3p`

Transcripts from Code sessions, the software development mode of Claude Desktop, are the exception. They go to `~/.claude/projects`, which is Claude Code's own folder in the user's home directory.